**Q: Can I set `inputSchema` to null on my MCP tool? Also, which JSON Schema version applies if I don't declare one?**

Null is not allowed. The Model Context Protocol (MCP) specification, version 2026-07-28, says a tool's `inputSchema`, the JSON Schema describing its expected parameters, MUST be a valid JSON Schema object. That holds even for a tool with no parameters, where the recommended value is `{ "type": "object", "additionalProperties": false }`.

On the version question: if the schema has no `$schema` field, it defaults to JSON Schema 2020-12. The same default covers `outputSchema`, the optional schema describing the structure of the tool's output.